**Q: My MCP server already lists each tool with a name, description and schema. In the Rust client from the MCP "Build an MCP client" tutorial, why can't I pass those straight to Claude?**

The information is the same, but the Rust types are different. The Model Context Protocol (MCP) describes a tool with one type, and the Anthropic Messages API expects another shape in its `tools` parameter. The tutorial bridges them with a free function, `convert_tools`, which copies each tool's name, description and input schema into a `ToolDefinition` that serializes to the shape `tools` expects:

```rust
fn convert_tools(tools: &[McpTool]) -> Vec<ToolDefinition> {
    tools
        .iter()
        .map(|tool| ToolDefinition {
            name: tool.name.to_string(),
            description: tool.description.as_deref().map(str::to_string),
            input_schema: Value::Object(tool.input_schema.as_ref().clone()),
        })
        .collect()
}
```

If an MCP tool has no description, the description is left out of the converted definition.